# A conversation about threads and agents in Managed Agents webhooks

Two engineers are adding webhooks to a multiagent application on Claude Managed Agents, where the agent that a session runs calls other agents in child threads.

**Ines:** Can we use webhooks on Claude Platform on AWS?

**Tomas:** Yes, in beta, the same status as on the Claude API. The beta header is `managed-agents-2026-04-01`. They report major state changes so that we don't poll, while most real-time interaction still goes through the SSE event stream.

**Ines:** To see a subagent start, I'd subscribe to `agent.created`.

**Tomas:** That event is about something else. `agent.created`, `agent.updated`, `agent.archived` and `agent.deleted` follow the agent resources in the workspace, and they're separate from the agent events on a session's stream. You want `session.thread_created`. It fires when a called agent starts work or when the session's advisor is consulted.

**Ines:** And `session.thread_terminated` tells me the subagent finished?

**Tomas:** No. A subagent that completes its work goes `idle`. `session.thread_idled` is the event for an agent in a multiagent interaction waiting for input. Termination means the child thread was archived or exhausted its retries.

**Ines:** Are there exceptions?

**Tomas:** An advisor thread terminates when its consultation completes. A workflow run's threads terminate when the server archives them, by the end of the run. All three thread events fire for each workflow run thread.

**Ines:** What about the primary thread?

**Tomas:** Its end shows up only as `session.status_terminated`, even if we archive the entire session.

**Ines:** Last one: does `agent.updated` catch every edit?

**Tomas:** Only those that publish a new version of the agent.